# Reminders in Cowork tasks and threads

Where an organization deploys Claude Desktop with its own model provider, Claude can pick a Cowork conversation up again at a later time. This is a reminder. You request one in plain language, inside a task or inside a project's thread, either to be reminded of something or to have something checked later. "Remind me at 3 PM to call Dana" is a typical request. When the time arrives, Claude continues in the conversation where you asked. Claude can also leave a reminder for itself in a task or thread, for instance to see whether a download has finished.

A second route exists when the organization has turned on the project coordinator, which gives a project its threads. A thread's menu then lets you set a reminder, and that reminder arrives in the project's chat, where Claude's message stands in a box. It is also the only kind that comes while the organization has scheduled tasks turned off.

Delivery depends on the app. A reminder in a task on your computer comes only while Claude Desktop is open. One that falls due while the app is closed comes after you open the app again.

Reminders also remain with their task on your computer. An export of your work leaves them out, and they stay behind if your organization moves your work to its own server. In those cases Claude Desktop names the reminders that you asked for, either in a notice after the move or on the last screen of an import or export, so that you can ask Claude to set them again.